**How to supply and later rotate a secret with the Anthropic Terraform provider**

Secrets and ordinary content take different paths through the beta `anthropics/anthropic` provider. This guide assumes Terraform 1.11 or later, the minimum for write-only secrets.

**1. Find the argument.** Open the resource's page on the Terraform Registry and look for arguments ending in `_wo`, the provider's marker for write-only. The Managed Agents types include `anthropic_beta_agent`, `anthropic_beta_environment`, `anthropic_beta_vault`, `anthropic_beta_vault_credential`, `anthropic_beta_memory_store`, `anthropic_beta_memory`, `anthropic_beta_deployment` and `anthropic_skill`. The Registry covers the remaining types and the data sources. Take argument names from those pages and not from Claude API request bodies, whose shapes can differ.

**2. Declare an ephemeral variable.**

```hcl
variable "service_token" {
  type      = string
  ephemeral = true
}
```

**3. Wire it in.** Assign `var.service_token` to the `_wo` argument, and give the matching `_wo_version` argument a value.

**4. Rotate.** Supply the new secret through the variable and change `_wo_version`. The changed version is how a new value gets sent.

**5. Protect the state anyway.** Write-only arguments cover secrets, not everything else. System prompts, the content of memories and inline skill files are kept in state unencrypted, so anyone who can read the state can read them. Choose an encrypted backend with access control. For the same reason, a token placed in a system prompt or a memory would end up readable in state.

The provider's own credentials are a separate matter. Keep API keys and tokens out of the `provider "anthropic"` block, because a saved plan would hold them.